The feature-dev plugin, Anthropic's Feature Development Plugin for Claude Code, runs a 7-phase workflow for building features, and its README names the cases where it should not be used. There are four of them: single-line bug fixes, trivial changes, well-defined simple tasks, and urgent hotfixes. The plugin lives in the claude-plugins-official repository and is launched with the `/feature-dev` command.